**Using your identity provider's tokens and groups**

To let callers authenticate with tokens from your OpenID Connect identity provider, and to derive their roles from the groups they belong to, you need the self-hosted form of Claude Managed Agents. Clients that rely on the server API key can continue using it alongside. The optional feature that provides this is single sign-on, which the hosted service doesn't have.